An empty connector listing does not prove that an advisor's platforms are disconnected. The reply "No installed connectors found" can appear while several connectors are live and working, and certain clients display a card to the user instead of handing data back. Claude is consequently instructed to regard a blank answer from `ListConnectors` as unknown; it must not conclude that nothing is connected. That observation and the rule built on it appear in alts-brief, the alternative-investments skill of Anthropic's Claude for Financial Advisors plugin.